Claude Managed Agents, Anthropic's managed replacement for hand-written agent loops, is offered in beta on four platforms: the Claude API, Amazon Bedrock, Claude Platform on AWS, and Claude Models on Google Cloud (Anthropic managed). Amazon Bedrock carries a caveat. Parts of the general migration guidance for Managed Agents don't apply there as written, so a Bedrock user should read Claude Managed Agents for Amazon Bedrock first.